**Decision Guide: Choosing What to Play with the Sonos Plugin for Claude**

The Sonos plugin in the Claude marketplace draws audio from several places. Its listing says it can play music and radio from the user's connected music services, or the user's Sonos favorites and Sonos playlists. The questions below match a listening goal to the plugin's tools, which are the named operations it provides, going by each tool's name.

**Is it something saved in Sonos?** For a Sonos favorite, the listed tools are `get_sonos_favorites` to look up and `play_sonos_favorite` to play. Sonos playlists have their own pair, `get_sonos_playlists` and `play_sonos_playlist`.

**Is it particular music?** Four tools are named for kinds of music selection: `play_track`, `play_album`, `play_artist` and `play_playlist`. Note that `play_playlist` and `play_sonos_playlist` are two separate entries in the list. A person unsure which services are on the system can turn to the lookup tool `get_registered_music_services`.

**Is it radio?** The listing offers both `play_radio` and `play_station`.

**Is it a player's line-in?** That case has one tool, `play_player_line_in`.

**Should the audio stop for now?** The tool is simply `pause`.

**Is the question about settings instead of content?** Two further lookup tools in the Sonos plugin are named for settings: `get_shuffle_repeat_crossfade` and `get_night_sound_and_speech_enhancement`.